IT staff and administrators are the department named on a Claude changelog entry about asking usage questions in ordinary language. In that entry, Anthropic reported that the capability had reached general availability for organizations on the Claude Enterprise plan, which is the account type the entry lists. The feature it announced is called Analytics Chat.